**`add-iam-policy-binding`, run once per role**

`gcloud kms keys add-iam-policy-binding` is run twice when a Cloud KMS key is prepared for Claude's customer-managed encryption keys (CMEK). Both runs carry `--project`, `--location`, `--keyring` and the same `--member`, Anthropic's service account, whose address must never come from email or chat. Only `--role` changes.

```bash
gcloud kms keys add-iam-policy-binding <your-key-name> \
  --project=<your-project-id> \
  --location=<region> \
  --keyring=<your-keyring-name> \
  --member="serviceAccount:anthropic-cmek-client-us@gcp-anthropic-cmek-clients.iam.gserviceaccount.com" \
  --role=roles/cloudkms.cryptoKeyEncrypterDecrypter

gcloud kms keys add-iam-policy-binding <your-key-name> \
  --project=<your-project-id> \
  --location=<region> \
  --keyring=<your-keyring-name> \
  --member="serviceAccount:anthropic-cmek-client-us@gcp-anthropic-cmek-clients.iam.gserviceaccount.com" \
  --role=roles/cloudkms.viewer
```